An operations manager at a small advisory firm keeps the list of tools that staff use. One adviser wants to add a stock data plugin to Claude, and the manager asks a simple question first: has anyone confirmed who the developer is?

The Claude marketplace listing for the ORTEX plugin answers this in a field called Developer tier, which for ORTEX reads Verified. The marketplace explains the label in one sentence: "Verified plugins come from developers whose identity Anthropic has verified."

As worded, the label concerns the identity of the developer, and Anthropic is the party that did the verifying. The same listing says that the plugin is made by ORTEX. The manager can therefore record ORTEX as the maker and Verified as the tier, and can follow the "Learn more" link beside the tier for further explanation.